**100 pages, counted across every PDF in a request**

Two slide decks of 60 pages each add up to 120 pages, which is too many to send together in one Claude API request under a ceiling of 100. All PDF documents in a request count toward the same total. That figure is the per-request page limit given in the Claude Cookbook recipe "Working with charts, graphs, and slide decks", published March 3, 2024, which noted an intention to raise it over time.